A Claude Messages API response whose `stop_reason` is `"end_turn"` came from a model that finished its turn naturally. A `stop_reason` of `"stop_sequence"` means generation halted on a custom string, and the singular field `stop_sequence` says which one. This response fragment reports a halt on `END`:

```json
{"stop_reason": "stop_sequence", "stop_sequence": "END"}
```

The strings that can trigger such a halt are the ones the caller listed in the optional request parameter `stop_sequences`.